**Q: Is Claude meant to tell me about status checks and conversation IDs while CoCounsel Legal research is running?**

No. The communication rules in the `cocounsel-legal:deep-research` skill tell Claude never to mention tool calls, tool-call budgets, polling, status checks, internal limits, conversation IDs, `percent_complete`, or any other implementation details to the user. Claude is to speak about the research itself and leave out the mechanics of tracking it. If Claude needs to pause before the Westlaw Deep Research run completes, for any internal reason, the skill says not to explain why. The user is to be told that research is ongoing and that a report will be completed soon.